Letting reviewers inherit whatever model the session uses by default counts as a deviation in the Claude Code Migration Kit, and it has to be logged. The rule applies to the adversarial reviewers who inspect rewritten tests for weakened assertions while the judge harness is being built. They are supposed to run on the reviewer model named in the Model plan, which is signed off at the feasibility gate. The requirement appears in `prompts/00b-judge-setup.md`.